A dashboard for a game studio's build-fixing agent has a panel that shows about 100 words of planning advice. The developer asked for "under 100 words," and the text sometimes overflows. The advice comes from the advisor tool (beta, type `advisor_20260301`) on the Claude Messages API, where an executor model consults a stronger advisor model.

A word limit written in the prompt is a soft constraint, so the advisor is able to run past it. The fix is to leave margin by requesting roughly 80 percent of the real ceiling. With a true limit of 100 words, the user message asks for 80:

```text
(Advisor: please keep your guidance under 80 words. I need a focused starting point, not a comprehensive plan.)
```

When a guaranteed bound matters, `max_tokens` on the advisor tool definition provides a hard ceiling, measured in tokens with a minimum of 1024.